# Glossary: enforcement terms for Claude Platform user profiles

**User profile.** The record, with a `uprof_` ID, that you create for one of your end customers. Inference requests made for that customer carry the ID.

**Enforcement action.** A restriction or a ban that Anthropic places on a single user profile. For as long as it is open, some or all inference requests carrying that profile's ID can be refused. Requests for your other end customers aren't affected.

**Restriction.** The milder action. It limits how Anthropic serves the end customer until it ends, and some of their requests might still go through.

**Ban.** The more severe action. Anthropic has stopped serving the end customer where the ban applies and doesn't plan to serve them there again. There is no end date, and the customer can't clear it.

**`enforcement_status`.** A one-value summary of the open actions:

- `banned`: a ban is open.
- `restricted`: one or more actions are open, and none is a ban.
- `unrestricted`: the profile shows no open action. Anthropic can still refuse a request carrying the ID for a reason that the enforcement fields don't show.

**`enforcement_actions`.** The list of open actions, empty when there are none. Every entry has these fields:

- `id`, which begins with `enac_`
- `type`, either `restriction` or `ban`
- `reason`, one of `unsupported_region`, `fraud_or_abuse`, `high_harm`, `usage_policy_violation`, `account_compromise` or `unspecified`
- `action`, what the end customer can do to clear it, which is always `null`
- `opened_at`, when Anthropic opened it
- `expires_at`, when it ends by itself, or `null` without an end date

**Unrecognized value.** A value in one of these fields that your code hasn't seen before. Anthropic can add values, so a parser has to cope with them.